**Q: I want to diagnose caching on my Claude requests from .NET. How is that switched on?**

Set the `Diagnostics` property and give it a `PreviousMessageID`. The feature is called cache diagnostics, and in the Claude API C# SDK it is requested like this:

```csharp
Diagnostics = new() { PreviousMessageID = ... }
```

The other types that come up with cache diagnostics are `CacheControlEphemeral` and `ContentBlockParam`. No beta endpoint is involved, because the feature is non-beta. An app that already calls `client.Messages.Create` with types from `Anthropic.Models.Messages` stays on that path and has no need for `client.Beta.Messages.*`.